**`/plugin install` and `--channels plugin:<name>@<marketplace>`**

`/plugin install` installs a Claude Code channel that has been packaged as a plugin, and `--channels plugin:<name>@<marketplace>` enables that channel for a session. Enabling is per session, separate from installing. A channel is an MCP server that pushes outside events into Claude Code. If the plugin comes from your own marketplace, it isn't on the approved allowlist and also needs `--dangerously-load-development-channels`. Channels are in research preview, and Team and Enterprise organizations must explicitly enable them.

```bash
claude --channels plugin:<name>@<marketplace>
```